**Keeping commands in place so that hooks do not run early**

A hook that runs while its command is still going, with no output, is a sign that your message sent the command to the background. Since version 2.1.359 of January 5, 2027, Claude Code has treated `PostToolUse` hooks this way on Bedrock, Vertex and Foundry, as well as whenever telemetry is off. The setting that holds commands where they are is `CLAUDE_CODE_DISABLE_BACKGROUND_TASKS`, given the value 1:

```
CLAUDE_CODE_DISABLE_BACKGROUND_TASKS=1
```